**Q: Where do GitHub secrets go in a Java Claude Managed Agents session? I see a vault ID and a token in the same builder chain and can't tell them apart.**

They are two credentials in two places. A vault, the Managed Agents store for credentials, holds the GitHub MCP credential, and you attach it with `.addVaultId(vault.id())` on `SessionCreateParams.builder()`. The mounted repository is a session resource, and it carries its own `authorizationToken`, a GitHub token set directly on the resource's builder.

```java
.addVaultId(vault.id())
.addResource(BetaManagedAgentsGitHubRepositoryResourceParams.builder()
    .url("https://github.com/org/repo")
    .mountPath("/workspace/repo")
    .authorizationToken("ghp_your_github_token")
    .build())
```

Both calls belong to the params you pass to `client.beta().sessions().create(...)` in the Anthropic Java SDK's beta namespace.